Claiming work on the host, and then handling each session's event stream, lease heartbeat and force-stop inside a container, all require authentication in the self-hosted Docker sandbox of the MongoDB Atlas cookbook for Claude Managed Agents. None of these steps uses an org API key. One Anthropic credential covers them all, the environment key, which the poller holds and which reaches every per-session container in the variable `ANTHROPIC_ENVIRONMENT_KEY`.